**`custom information document` in ASM**

`custom information document` holds vendor-specific fields that don't map to standard Allotrope Simple Model (ASM) terms. The field classification guide of the instrument-data-to-allotrope skill, in the Bio-Research plugin, illustrates it with a liquid handler. There it is nested inside a `device control document` entry and carries `probe`, `pod`, `source labware name` and `destination labware name`:

```json
"device control document": [{
  "device type": "liquid handler",
  "custom information document": {
    "probe": "2",
    "pod": "Pod1",
    "source labware name": "Inducer",
    "destination labware name": "GRP1"
  }
}]
```